**What to keep out of CLAUDE.md**

CLAUDE.md, the project context file read by Claude Code, becomes part of Claude's system prompt. For that reason Anthropic's CLAUDE.md guide says to treat it as documentation that could be shared publicly. The guide warns against including sensitive information, API keys, credentials, database connection strings or detailed security vulnerability information. That warning applies especially when the file is committed to version control.